`agent.custom_tool_use`, `agent.tool_use` and `agent.mcp_tool_use` are the Claude Managed Agents (beta) events from which the TypeScript reference custom tool loop records tool calls, keyed by event `id`. Each call is marked closed when a matching result event appears: `user.custom_tool_result` points back through `custom_tool_use_id`, `agent.tool_result` through `tool_use_id`, and `agent.mcp_tool_result` through `mcp_tool_use_id`.

```typescript
switch (event.type) {
  case "agent.custom_tool_use":
  case "agent.tool_use":
  case "agent.mcp_tool_use":
    calls.set(event.id, event);
    break;
  case "user.custom_tool_result":
    states.set(event.custom_tool_use_id, "closed");
    break;
  case "agent.tool_result":
    states.set(event.tool_use_id, "closed");
    break;
  case "agent.mcp_tool_result":
    states.set(event.mcp_tool_use_id, "closed");
    break;
}
```